Each step up from the $1 input and $5 output per million tokens of Claude Haiku 4.5 doubles the base price: $2 / $10 buys Claude Sonnet 5.6, $4 / $20 buys Claude Opus 5.6, and $8 / $40 buys Claude Fable 5.2. Below all of them, a price that starts from $0.10 / $0.50 belongs to Claude Haiku 5.5. A 50% discount applies when requests go through the Batch API.